**Q: Checking my understanding of the Claude for Law School Clinics plugin: the deadlines and communication history in a handoff memo get pulled from existing files. Correct?**

Correct. In the legal-clinic plugin of Anthropic's claude-for-legal repository, a handoff memo is the end-of-semester write-up of a case for the student who inherits it, and two of its parts are drawn from other files. The pending deadlines come from `deadlines.yaml`. The communications history comes from `client-comms/[case-id]/log.md`, where `[case-id]` stands for the identifier of the case that the memo covers.